`ProcessedAt` on a `BetaManagedAgentsUserToolConfirmationEvent` is what a C# client of Claude Managed Agents (beta) checks before running a custom tool call that it approved. The event is the server's echo of the confirmation. While `ProcessedAt` is null the confirmation is queued and can still be dropped, so the tool must wait. Run it when the value is non-null and `Result == "allow"`. Until then, hold the call in a dictionary keyed by call ID.

```csharp
Dictionary<string, BetaManagedAgentsAgentCustomToolUseEvent> approved = [];

// In the stream loop; Run is your function that executes the tool.
if (e.Value is BetaManagedAgentsUserToolConfirmationEvent echo && echo.ProcessedAt != null
    && approved.Remove(echo.ToolUseID, out var confirmed) && echo.Result == "allow")
    await Run(confirmed);
```